Keeping thinking light after leaving Claude Haiku 4.5 no longer involves a token budget. Suppose an application had thinking off, or capped it with a small budget to save tokens. On Claude Haiku 5.5 it should either omit `thinking` or send `thinking: {"type": "adaptive"}`, then pick a lower effort level. At that level the model reasons less, and simpler requests may get no thinking at all. The Messages API parameter that holds the level is `output_config.effort`.